**I've used Terraform for years, but this one puzzled me: I enabled an Anthropic federation rule for a workspace and `workspace_name` came back null. Did something fail?**

A null there matches the documented behavior. On the `anthropic_federation_rule_workspace` resource in the Anthropic Terraform provider, `workspace_name` is a read-only String holding the workspace display name, and its description reads: "Populated when listing; null in the enable response." The enable response is what comes back when the rule is turned on for the workspace, so the display name is absent at that point and appears when listing. To identify the workspace right after enabling, use the tagged workspace ID, which is in both `workspace_id` and the read-only `id`.